**I capped my Managed Agents session at $0.10, but it paused showing $0.12 spent. Is the budget buggy?**

That result is expected. Claude Managed Agents (beta header `managed-agents-2026-04-01`) enforces a session budget between model requests. The request that crosses the line is allowed to finish, and only then does the session pause with the stop reason `budget_reached`. As a result the recorded `list_cost`, the tracked spend at public list price, can end up slightly above `max_list_cost`, the cap you set, just as in your $0.12 against $0.10. When choosing the cap, allow for that margin of one model request.